Tineo gives Claude two kinds of lookup once the plugin is connected to a Tineo account. One is travel search, which covers flights, hotels, Airbnb stays, restaurants and things to do. The other is finding details across the user's own trips and travel documents. Adding a result to the Tineo itinerary does not book it with the provider.